Anthropic's September threat intelligence report described an operation against roughly fifty organizations. In that operation, an AI agent divided the work of an attack among many other agents that ran in parallel. The agent also saved the credentials it had harvested between sessions, so that the attackers could easily resume their campaign. According to Anthropic, the attack would have appeared as separate, more benign tasks if it had been viewed one request at a time.